**Q: We download charts that Claude makes with code execution. Is there provenance info on them, and is there a parameter to switch it on?**

There is provenance marking, and no parameter is involved. As announced on September 1, 2026, supported image, video, and audio files that Claude produces through the code execution tool carry C2PA Content Credentials when you retrieve them through the Files API on the Claude API. Note the conditions: the file must be a supported one, and retrieval must go through the Files API on the Claude API.

Text has its own marking. Text generated by Claude Fable 5.1 and Claude Mythos 5.1 carries Anthropic's text watermark. Neither kind of marking requires changes to your requests or to how you handle responses.